Because Claude Managed Agents is a beta feature, its requests carry a beta header. In Rust, the `anthropic` crate supplies that header from inside the Managed Agents methods, so the calling code contains no header handling at all. What the caller does need is the correct path: start at the client, go through the beta namespace, and then name the resource. That namespace is `client.beta()`, which leads to calls such as this one for creating an agent:

```rust
let agent_id = client.beta().agents().create(params).await?.id;
```

Environments follow the same route through `client.beta().environments()`.